# Questions about when Claude Desktop's remote processes stop

Claude Desktop's SSH sessions run Claude Code on a remote machine, under a helper process that Desktop installs there (`server` on Linux and macOS).

**I quit Desktop. Why is Claude Code still running on the server?**
On a Linux or macOS remote machine, the helper and Claude Code can both keep running after Desktop disconnects or quits.

**Will they run forever?**
No. If Desktop goes 30 days without connecting, the helper stops and ends all the Claude Code processes under it. Several things can end the processes sooner.

**Can I shorten that wait?**
On a Linux remote machine, yes: an administrator can set a limit on how long the processes run with no connection. The instructions are written for organizations on third-party providers, yet the limit also applies to users with a Claude account.

**The task finished, but its process is still there. How does it end?**
A completed task doesn't end the session's Claude Code process. The user ends it by archiving the session, and Desktop must be connected to the remote machine when they do.

**I have the opposite problem: tasks die as soon as the SSH connection closes.**
On Linux, look at systemd-logind's `KillUserProcesses` setting. When it is `yes` and applies to the user that Desktop logs in as, that user's processes end as the SSH connection closes. Exempting the user keeps tasks running, and the `KillExcludeUsers` setting is one way to do that.